The `user` and `assistant` roles in the beta Claude Messages API mark the two sides of a conversation, and Claude models are trained to operate on turns that alternate between them. If the `messages` parameter of a `POST /v1/messages` request contains consecutive turns with the same role, those turns are combined into a single turn. The rule covers consecutive `user` turns and consecutive `assistant` turns alike.